Planning a system in which several agents share a large code migration, a staff engineer asks which orchestration styles he can use on Amazon Bedrock.

The Anthropic Terraform provider's `anthropic_beta_bedrock_agent` resource manages a Claude Managed Agents agent on Amazon Bedrock, and its optional `multiagent` argument holds the multiagent orchestration configuration. Amazon Bedrock supports only one type for it, `coordinator`. A request with any other type fails with a 400 error, so his design has to use that type. In Terraform the type appears as a key with an `agents` list beneath it:

```terraform
multiagent = { coordinator = { agents = [{ self = {} }] } }
```

He can also omit `multiagent` entirely, since only `execution_identity`, `model` and `name` are required.